A build engineer added an allow rule so that Claude Code could delete files without interrupting her. Routine cleanups now go through quietly, but when a command would remove the whole working directory, an approval prompt appears anyway. She suspects that her rule is broken.

The rule is fine. With the permission mode set to `default`, Claude Code requires approval for an `rm` or `rmdir` command that it recognizes as removing the working directory or another critical path, and a matching allow rule doesn't skip that approval.

One exception matters if she changes her setup. Under the sandbox's auto-allow mode, some critical-path removals in inline scripts run without that approval. The check also applies only to commands recognized as such removals, and it is a permission gate, not a sandbox.